The Claude Design intro animation, which plays when a user signs up for Claude Design, was made in the tool itself, though not directly. Nate Parrott, the Anthropic product designer who built Claude Design, is not an animator. He first had Claude Design build him a bespoke video editor, and then he used that editor to create the animation.